**`Bash(rm *)`, `Bash(sed *)` and `xargs` (breaking change)**

Bash allow rules such as `Bash(rm *)` and `Bash(sed *)` permit matching commands in Claude Code, but version 2.1.347 (December 14, 2026) narrowed their reach in a breaking change. The rules stopped covering those commands when `xargs` runs them. In that case Claude Code asks for permission, and in `claude -p` the command is refused.

```
Bash(rm *)
Bash(sed *)
```